Priya, a backend engineer, spent most of her day in Claude Code. Her team had already set up two AWS agents, one for operations and one for security, and she wanted to reach them from the editor where she was writing code.

AWS Agents for DevSecOps is a plugin listed in the Claude marketplace for this purpose. It brings a user's AWS Ops Agent and AWS Security Agent capabilities into Claude Code. Priya works with both agents through conversational prompts, so she can ask about an incident or request a vulnerability scan without leaving her editor.

The setup has three steps: install the plugin, configure AWS credentials, and then type requests in natural language. One example prompt from the plugin's listing is "Scan this directory for security vulnerabilities".